When `tool_choice` is `auto`, Claude may either reply directly or request a tool, so the calling program has to find out which happened. The Claude Cookbook "Tool choice" notebook, which runs on Claude Haiku 5.5 with the Anthropic Python SDK, branches on a block type. A direct answer shows up as `"text"` and a tool request as `"tool_use"`. Thinking blocks can precede the tool request on that model. The block examined is the final one returned by `client.messages.create`, namely `response.content[-1]`:

```python
last_content_block = response.content[-1]
if last_content_block.type == "tool_use":
    print("Claude wants to use a tool")
elif last_content_block.type == "text":
    print("Claude did NOT call a tool")
```